Signing in to a FHIR server and ending the session are handled by a small group of tools that prompt every time they are called. To start, an agent calls `connect({base_url?, client_id?, bearer_token?, scope?})`, where every field may be omitted. A pasted callback address is passed to `connect_complete({callback_url})`, and `disconnect()` closes things out. These three make up the auth/session category of mcp-server-fhir, the experimental FHIR MCP server in the anthropics/healthcare repository.